# Worked example: bash and text editor results in a request

A developer is writing test fixtures for a client of the beta Messages API of the Claude API (`POST /v1/messages`). The fixtures model result blocks for bash code execution and text editor code execution. All IDs below are placeholders.

**Fixture 1: a file creation.** The outer `text_editor_code_execution_tool_result` block needs `content` and `tool_use_id`, and `cache_control` may be added. Four shapes fit in `content`: an error, a view result, a create result or a string-replace result. The create result has one boolean, `is_file_update`.

```json
{
  "type": "text_editor_code_execution_tool_result",
  "tool_use_id": "srvtoolu_example1",
  "content": {
    "type": "text_editor_code_execution_create_result",
    "is_file_update": false
  }
}
```

**Fixture 2: a successful bash command.** A `bash_code_execution_tool_result` has the same two required fields and the same optional `cache_control`. On success it wraps a `bash_code_execution_result` with `stdout`, `stderr`, a numeric `return_code`, and a `content` array of `bash_code_execution_output` entries, each naming a `file_id`.

```json
{
  "type": "bash_code_execution_tool_result",
  "tool_use_id": "srvtoolu_example2",
  "content": {
    "type": "bash_code_execution_result",
    "stdout": "done\n",
    "stderr": "",
    "return_code": 0,
    "content": [{"type": "bash_code_execution_output", "file_id": "example_file"}]
  }
}
```

**Fixture 3: failures.** The developer generates five error cases per tool. For `bash_code_execution_tool_result_error` the codes are `invalid_tool_input`, `unavailable`, `too_many_requests`, `execution_time_exceeded` and `output_file_too_large`. For `text_editor_code_execution_tool_result_error` the first four are the same and the fifth is `file_not_found`. The text editor error can also have an `error_message`, so its fixtures include cases with and without that field.

```json
{
  "type": "text_editor_code_execution_tool_result",
  "tool_use_id": "srvtoolu_example3",
  "content": {
    "type": "text_editor_code_execution_tool_result_error",
    "error_code": "file_not_found"
  }
}
```